A developer is building a tool that tidies up CSV exports for an accounting firm. The agent doing the work needs somewhere to run, and since the job only reshapes files, she sees no reason to give it open access to the network.

Claude Managed Agents (beta) has a resource for this called an environment, which sessions later reference by ID. A cloud environment with limited networking fits her case. In the Anthropic C# SDK, the cloud configuration is `BetaCloudConfigParams`, and its `Networking` property takes `BetaLimitedNetworkParams`:

```csharp
using Anthropic.Models.Beta.Environments;

var environment = await client.Beta.Environments.Create(new()
{
    Name = "my-dev-env",
    Config = new BetaCloudConfigParams { Networking = new BetaLimitedNetworkParams() },
});
```

She runs this during setup and stores `environment.ID`, then passes it as `EnvironmentID` when she creates sessions. The method adds its beta header without any extra code.